**Unfamiliar spans in a tracing dashboard**

After a dependency update, Tomás, a site reliability engineer, notices new entries for Claude calls in his service's traces. Nobody on his team wrote that instrumentation.

The entries come from the Anthropic TypeScript SDK, which gained native OpenTelemetry tracing in version 0.134.0 (2026-10-14). If an app registers a global tracer provider, the SDK creates spans (timed records of operations) with it after upgrading, and those spans are exported with the rest of the app's traces. Requests also get trace context headers from the global propagator.

Tomás can keep the spans and see Claude calls next to his other operations. To turn the tracing off, he has two options. One is to pass `openTelemetry: false` to the client. The other is to set an environment variable:

```bash
export ANTHROPIC_OPEN_TELEMETRY=false
```